**Inherited Mac, existing `/etc/synthetic.conf`. How do I tell whether to add the `mnt` line?**

It will host a self-hosted Claude Managed Agents worker with memory stores (beta on the Claude API).

**Answer:** Inspect the file before editing it:

```bash
cat -et /etc/synthetic.conf
```

Tabs appear as `^I` and line ends as `$`. Then act on what you see:

- `mnt^ISystem/Volumes/Data/mnt$` is present: the step is already done, so move on to creating the link.
- Another line starts with `mnt`: stop, because something else on this Mac already defines `/mnt`.
- The last line lacks `$`: end it with `echo | sudo tee -a /etc/synthetic.conf`, then add the line.
- Empty output, `No such file or directory`, or anything else: add the line.

```bash
printf 'mnt\tSystem/Volumes/Data/mnt\n' | sudo tee -a /etc/synthetic.conf
```

Run that last command only once.